**Three cost curves: how prompt cache settings respond to pauses**

Prompt caching on the Claude API bills a repeated prefix at a read price while the cache is alive and at a write price when the prefix must be stored again. Anthropic ran a 20-issue triage job on Claude Fable 5.1 and Claude Fable 5.2 under three schedules: no pauses, 10% of turns paused, and every turn paused 6 minutes. Each cache setting traced its own shape. All amounts are mean USD per session, in schedule order.

The plain 5-minute cache gave a steep curve. Claude Fable 5.1 cost $2.42, $4.50, and $22.89, and Claude Fable 5.2 cost $2.18, $4.16, and $20.36. A 6-minute pause outlasts a 5-minute cache.

The 1-hour cache gave a nearly level line: $3.09, $2.96, and $3.01 on Claude Fable 5.1, and $2.66, $2.82, and $2.61 on Claude Fable 5.2. It began higher than the other settings and stayed about where it began.

The third setting pairs the 5-minute cache with keep-alive requests, which resend the unchanged prefix with `max_tokens: 0` before the cache expires. Its slope was gentle: $2.29, $2.36, and $2.62 on Claude Fable 5.1, and $2.23, $2.29, and $2.50 on Claude Fable 5.2.

Laid over each other, the keep-alive line sits below the 1-hour line at all three schedules on both models. Against the plain 5-minute cache it lost in one place, with no pauses on Claude Fable 5.2, where $2.18 beat $2.23.

These curves vary how often pauses occur, not how long they last. In a separate schedule of 45-minute pauses, run on a 5-issue subset, the order reversed and the 1-hour cache was cheaper than keep-alive on both models.